Anthropic's on-demand webinar "How to transform work with Claude for Excel and Claude for PowerPoint" is presented with two claims about output. The first is that anyone can now go from raw data to polished, publication-ready outputs with Claude acting as a strong thinking partner. The second concerns time: according to Anthropic, Claude in Excel and PowerPoint helps users deliver publication-quality workbooks and slides "in hours, not weeks."